# How a Portfolio Review Gets Started in Claude for Financial Advisors

The `portfolio-rebalance-review` skill in Anthropic's Claude for Financial Advisors plugin gives Claude instructions for opening a review. They cover five steps.

**1. Collect the inputs.** Only a client or household name is required. The advisor may also say which accounts to include, supply the model portfolio or IPS (investment policy statement) targets if they are not on file, and choose between analysis only and a full rebalance prep.

**2. Confirm the household.** No data is pulled until the household is confirmed. If a name search produces more than one match, Claude is to show the candidates and ask the advisor to choose. A name match alone is never enough to proceed, and every other skill in the plugin follows the same rule.

**3. Find out what is connected.** Firms differ in where portfolio data lives. It may sit in a portfolio platform (Orion Connect, Addepar or Envestnet/Tamarac) or with the custodian. Claude is told to look for each platform's tools under that platform's own name and not to guess at tool-name prefixes.

**4. Set expectations without asking permission.** Invoking the skill already counts as the go-ahead. Once it has the household, Claude should say that the review can take a few minutes once portfolio data starts flowing across steps, and should not ask whether to proceed.

**5. Report the systems in the same breath.** Claude names the systems it will pull from and the relevant ones that are not connected. "Not connected" here means Claude looked and found no tools; an advisor's statement that a system is unconnected does not put it on that list. A one-line offer to connect one follows, and the review continues without waiting on it. A provider the advisor has already said they don't have is not brought up again.